**Reference card: paths into a message batch result (Anthropic C# SDK)**

Each item streamed from a finished Claude message batch has a `Result` property. Code first picks the outcome on `item.Result` and then follows a property path from the variable that the pick method fills in.

**Outcomes.** There are four: succeeded, errored, canceled and expired. The matching checks are `TryPickSucceeded`, `TryPickErrored`, `TryPickCanceled` and `TryPickExpired`.

**Path to the text.** After `TryPickSucceeded(out var ok)`, start at `ok.Message.Content`. Unwrap every content block with `.Select(b => b.Value)`, narrow the sequence with `.OfType<TextBlock>()`, and read `.Text` on each remaining block. The file needs `using System.Linq;` for those two operators.

**Path to the error type.** After `TryPickErrored(out var failed)`, the type lies two `.Error` levels down and is read with `.Raw()`. The doubled name in `failed.Error.Error.Type.Raw()` is correct and is not a typo.

**Both paths together**, for one `item` of the stream:

```csharp
if (item.Result.TryPickSucceeded(out var ok))
{
    foreach (var text in ok.Message.Content.Select(b => b.Value).OfType<TextBlock>())
    {
        Console.WriteLine($"{item.CustomID}: {text.Text}");
    }
}
else if (item.Result.TryPickErrored(out var failed))
{
    Console.WriteLine($"{item.CustomID}: {failed.Error.Error.Type.Raw()}");
}
```

`item.CustomID` is the label that was given to the request at submission.

**Warning.** This `if` / `else if` pair covers two of the four outcomes. A canceled or expired result matches neither branch and prints nothing. To handle those results, add branches that check `TryPickCanceled` and `TryPickExpired` on `item.Result`.